Anthropic SDK tracing emits OpenTelemetry spans to a tracer provider, the object that creates spans and hands them to your exporter. If no SDK spans appear, confirm that the provider is registered before the first call, that the SDK is installed as tracing setup requires (the latest version), and that `ANTHROPIC_OPEN_TELEMETRY` isn't `false`. Java has one more cause: when spans don't reach the registered provider or trace context doesn't reach the Claude API, another dependency sets `opentelemetry-api` below 1.57.0. Upgrading it to 1.57.0 or later fixes that.